For a machine caller with a deadline, the `/claude-api latency-optimize` workflow assumes that the wait that usually matters is the whole call at a high percentile, measured against the deadline. A high percentile looks at the slow end of a Claude application's requests: p90 is the slowest 1 in 10 and p99 the slowest 1 in 100. This departs from the general default, which is the median wait with no target.